If an organization's identity provider can complete a sign-in on a Windows device without prompting the user, Claude Desktop 20.10192.0 or later can use that to connect users to a managed MCP server with no click. People on macOS and Linux don't get this and keep clicking to sign in. The administrator sets the server's **OAuth** menu to **Bring your own client** and turns on the **Auto-connect** switch, whose key is `oauth.autoConnect`.